**Long unattended `claude -p` job, waiting on a usage limit. Can I read the reset time from the stream?**

You can, under specific conditions. Claude Code's `system/api_retry` event, emitted in `stream-json` output before a retry, can include an optional `usage_limit` object. It is present only while the retry waits for a usage limit to reset with `CLAUDE_CODE_RETRY_WATCHDOG` set, and it requires Claude Code v2.1.348 or later.

The object's `resets_at` value is the reset time in Unix seconds, not milliseconds, unlike the event's `retry_delay_ms` field. Its `rate_limit_type` value names the limit, such as `seven_day`. That name is optional, so your parser should cope when `usage_limit` arrives without it.